# Worked example: letting Claude Science write to a data folder

Priya has a Linux server connected to Claude Science with remote control, the method where you run the **Add compute** command on the machine and code runs in a sandbox. By default, Claude reads her data folders without changing them. She now wants cleaned count tables saved into `/data/liver-rnaseq`.

**Step 1: check the connection date.** Priya connected the server in November 2026. Any machine connected on or before December 17, 2026 needs the **Add compute** command run on it again before code can change files, so she reruns it and answers yes to the questions.

**Step 2: ask, then choose a scope.** She asks Claude to save files in the folder and has two options.

* She can accept Claude's offer to switch **File access** from **Read-only** to **Read and write**. That covers every chat on the machine, and Claude can then change files in most of her folders without asking again. Asking Claude to set it to **Read-only** reverses this, but code already running can keep changing files until it stops.
* She can tell Claude to ask for only `/data/liver-rnaseq` and allow it. The permission covers that folder for the rest of this chat.

Priya needs one folder today, so she takes the second option.

**Step 3: weigh the risk.** Under either option, code can change and delete files with no undo, or leave behind a file that later runs as her outside the sandbox. Had she named a riskier folder, such as one holding programs, Claude would have explained the risk and asked again.

**One limit remains.** Slurm batch jobs in the sandbox can still only read these folders, whichever option she picked.